# Worked example: cost per claude.ai Project over three days

An administrator of a Claude Enterprise organization wants to know what each claude.ai Project cost. She calls the Claude API's beta Get Cost By Dimension endpoint (authentication omitted):

```http
GET /v1/organizations/analytics/cost?starting_at=2026-09-01T00:00:00Z&ending_at=2026-09-03T17:45:00Z&group_by[]=claude_project_id
anthropic-beta: analytics-usage-cost-2026-08-24
```

The dimension is for Claude Enterprise only, and an organization that can't use it gets a 400 for grouping or filtering by it. Rows carry Project IDs such as `claude_proj_...` or `chan_...`, never names.

Each row's `ending_at` is 17:00 UTC on September 3, not 17:45. Without a time bucket the report covers whole hours, so the requested end is rounded down to the hour, and it is exclusive. Had she omitted `ending_at`, the end would be the earlier of now and `starting_at` plus 31 days, rounded the same way. With buckets, it is the bucket's end.

One row has a null Project. It can hold usage outside a Project, products that record no Project, most usage from before Project IDs were captured, and some usage with no Project assigned when it ran.

Next she wants hourly detail. Grouped only by `claude_project_id`, Project tags or both, a range may span at most 3 days with `time_bucket_width` `1h` and 6 hours with `1m`, so her range fits `1h`. Adding `cost_type` or `token_type` does not count as another dimension. Adding `model` does, and then she needs daily buckets or none, an `ending_at` and at most 3 days. She cannot add `group_by[]=rbac_group_id` or `rbac_group_ids[]` at all.

A parent organization's API key has tighter limits: it can group by `claude_project_id` only with daily buckets or none, cannot group by a Project tag, and cannot add another dimension.